**Researching a company that isn't publicly listed**

An associate at a small investment firm has been asked to learn about several privately held businesses before a Monday meeting. She already works in Claude and wonders whether it can pull private-company information for her.

The Claude marketplace lists a plugin called PrivCo Data for this purpose. It provides PrivCo private-company intelligence and bundles two kinds of help. The first is a set of 17 MCP tools, which Claude can call to reach the PrivCo data. The second is a skill that teaches Claude the filter semantics and workflows for those tools, meaning what each search filter expects and how the tools are used together.

That pairing suits her situation, because Claude gets both the access and the instructions for using it correctly. To get the plugin, she opens its marketplace listing and selects "Add to Claude".